**Remote Control connection failures in Claude Code**

A Remote Control connection failure in an interactive Claude Code session shows up in three places. The `/rc` indicator, which marks the link between your local session and claude.ai, changes to show the failure. Claude Code states the reason in a notification and also adds the reason to the conversation. Running `/remote-control` reconnects, except when the reason says the session changed somewhere else, such as on another device. If the command opens a dialog reading `Remote Control isn't connected.`, do what the dialog says, for example running `/login` or selecting **Continue** and trying again.